**Q: At which points does a person have to sign off in the Claude for Manufacturing supplier RFQ flow?**

The `supplier-quote-request` skill marks two human gates, meaning points where the work waits for the buyer. The first comes after the RFQ (request for quote) package is built and candidate suppliers are listed: the buyer releases the package. The second concerns the emails. The skill writes one email draft per supplier, and the buyer sends them. Its quick-start outline shows both gates in these lines:

```
→ GATE: the buyer releases the package
→ One email draft per supplier. GATE: the buyer sends. Nothing is sent here
```